The `claudeProcessWrapper` setting is one thing to consider when conversations are missing from Session history or the sessions list in the Claude Code VS Code extension. If you use this setting, update the extension to version 2.1.304 or later to see the missing conversations. Session history and the sessions list are the two places where the extension shows saved conversations with Claude.